# Worked Example: Fetching a Code Review Prompt over MCP

A client using the Model Context Protocol (MCP), specification version 2026-07-28, wants to run a server's code review template. It discovers the prompt first and uses it second.

**Step 1: discover.** The client sends `prompts/list`, and the returned list contains this definition:

```json
{
  "name": "code_review",
  "title": "Request Code Review",
  "description": "Asks the LLM to analyze code quality and suggest improvements",
  "arguments": [
    {"name": "code", "description": "The code to review", "required": true}
  ]
}
```

The value `code_review` uniquely identifies the prompt. The display name in `title`, the human-readable `description` and the customization list in `arguments` are optional, as is `icons`, an array of icons for user interfaces that this definition leaves out.

**Step 2: use.** The client sends `prompts/get`. The required `_meta` fields are omitted here for brevity, but every real request MUST include them.

```json
{
  "jsonrpc": "2.0",
  "id": 2,
  "method": "prompts/get",
  "params": {
    "name": "code_review",
    "arguments": {"code": "def hello():\n    print('world')"}
  }
}
```

**Step 3: read the content.** The result's `messages` array holds one `PromptMessage`:

```json
{
  "role": "user",
  "content": {
    "type": "text",
    "text": "Please review this Python code:\ndef hello():\n    print('world')"
  }
}
```

The `role` identifies the speaker and accepts two values, "user" and "assistant". The content here is `text`, a plain text message and the most common type for natural language interactions. A message could instead carry any of the other four types: `image`, `audio`, `resource_link` or `resource` (an embedded resource).